Sofia likes the animated line that Claude Code shows while Claude works, but she wishes it also said how many tools have run. Her first attempt drew a static line and lost the animation.

In a mod, a Claude Code plugin with JavaScript hooks, that line is the `Spinner` render site, one of the named places a `ui.render` hook can change. To keep Claude Code's drawing and alter one detail, the hook passes `next` a copy of the event with changed `props`. Here `suffix` is the text after the spinner's word:

```javascript
let calls = 0

on('tool.call', async ($, e, next) => {
  calls += 1
  $.ui.invalidate('ui.render')
  return next(e)
})

on('ui.render', { component: 'Spinner' }, async ($, e, next) => {
  return next({ ...e, props: { ...e.props, suffix: ' · tool calls: ' + calls + '…' } })
})
```

The spinner keeps its animation and its word. After two calls it reads `Thinking · tool calls: 2…`.